A team building a code-migration assistant uses the advisor tool on the Claude API, a tool that makes calls to a model of its own. They want to see how many tokens those consultations consume and which model answered them, and they have been estimating it by hand in a spreadsheet.

Claude API tracing, which exports OpenTelemetry spans for API requests to a destination the organization sets up, supplies the real figures. Since December 16, 2026, it covers the advisor tool's calls to its model. Each call gets its own span, a timed record of one operation, with this name:

```
anthropic.model_request
```

The span carries the advisor's model and its token usage. In their monitoring system, the team can find the `anthropic.model_request` spans for the advisor's calls, group them by model, and add up tokens. Counting those spans shows how often the advisor's model was called.